**Q: What counts as a good below-level math scaffold in `k12-lesson-differentiation`?**

One that routes students up to grade-level work and is grounded in a named prerequisite. This is Rule R3, teach-up via named prerequisite, in the math reference of the skill in Anthropic's k12-teacher-skills repository. The rule rejects scaffolds that are "just easier." Its approved pattern reads: "Below-level uses [visual model] to surface the [concept] from [prior standard]; students apply that representation to the grade-level problem." The pattern it marks as wrong reads: "Below-level uses simpler numbers / shorter text / fewer steps." The approved version names the prior standard and brings students back to the grade-level problem.